**Whether a tool still runs after an interrupt**

A tool call that is waiting on a hook callback does not go ahead if the application interrupts the query at that moment; Claude Code cancels it. Applications built on the Claude Agent SDK should note one version caveat. On earlier releases the tool could still execute when the interrupt landed while a `PreToolUse` callback had not yet returned, and those releases are the Claude Code versions prior to v2.1.208.